Sun-hee is a cloud engineer whose services call Claude through Claude Platform on AWS. A flagged message lists an ARN ending in a session name that looks like a coworker's name, and she wants to know how far to trust it.

In a result from Get Review Item (`GET /v1/compliance/review/items/{item_id}`, beta Compliance API), a `federated_actor` is the cloud identity that sent the message through Claude Platform on AWS or Claude Models on Google Cloud (Anthropic managed). Its `provider` has type `aws` (`account_id`, `signed_principal`) or `gcp` (`project_number`).

On AWS, `subject` is the ARN of the caller's session, or of its IAM principal when there is no session. The last part of a role session's ARN is the session name, which the caller may have chosen. AWS signed `provider.signed_principal`, the ARN of the caller's IAM principal, so Sun-hee relies on that value.